**Workflows after a restart**

Workflows in Claude Code were improved in two ways by version 2.1.353, released December 18, 2026. In cloud and Remote Control sessions, they became able to continue by themselves after a restart. In addition, a resumed workflow stopped rerunning agents that had finished out of order.